**Q: Hotkeys for an open issue in Canopy?**

The Canopy build plan, `prompts/canopy/BUILD_PLAN.md` in Anthropic's archived GitHub repository anthropics/riv2025-long-horizon-coding-agent-demo, defines seven keyboard shortcuts for the issue detail panel of the JIRA-like Canopy app:

- Escape closes the panel.
- E edits the summary.
- M assigns the issue to you.
- A opens the assignee dropdown.
- L opens the labels dropdown.
- P opens the priority dropdown.
- C focuses the comment input.

M and A both concern assignment, but M is "assign to me" while A opens the dropdown for choosing an assignee.